**Stopping batched clicks and keystrokes**

*Is there a `configs` switch that turns off batching? My remote desktop bridge accepts a single command per round trip.*

The control is on the request, not in `configs`. Set `disable_parallel_tool_use` to `true` inside `tool_choice` on your Claude API request.

With the `computer_toolset_20260801` toolset, Claude often returns several `tool_use` blocks in one turn, which is called a batch action. Once parallel tool use is disabled, Claude returns at most one member `tool_use` block per turn, where a member is an individual action such as `left_click` or `type`. That matches an agent loop like yours, which can run only one action for each round trip. `configs` covers something else: each member's `enabled` and `defer_loading` settings.